**Coordinate rescaling: the steps and the divisor**

Coordinate rescaling moves a point returned by the Claude API from the resized image to the original one. First clamp x and y to the resized width and height, then multiply by the original dimension over the resized dimension. In Python:

```python
x = min(max(x, 0), resized_width)
y = min(max(y, 0), resized_height)
x_original = x * original_width / resized_width
y_original = y * original_height / resized_height
```

The divisor is the resized size. Claude pads images to a multiple of 28 on the bottom and right, but the padded size never enters the formula, and you should not add that padding yourself.